**Testing brevity across a conversation**

In a conversation of several turns, what a person does next depends on what the agent just showed them. A test that replays fixed user messages ignores this dependence, whatever the agent says. For that reason, a developer who shortens a multi-turn Claude API agent's replies to save time needs an eval with responsive user turns, ones that react to the agent's replies, to see the real effect.